The worker-classification skill, part of the employment-legal plugin in Anthropic's claude-for-legal repository, classifies a proposed worker engagement as employee, independent contractor, temp or vendor. Before its workflow begins, it tells Claude to read `~/.claude/plugins/config/claude-for-legal/employment-legal/CLAUDE.md` for four things: the company's jurisdictional footprint, any classification history or prior settlements noted there, the escalation table, and any house classification policy the team has recorded. Claude is also told to prepend the work-product header found under `## Outputs` in that same file. The header differs by user role.